**Spot the bugs: a broken Claude API request in Go**

The snippet below tries to ask Claude a question with the Claude API Go SDK. It has three mistakes. Find them before reading on.

```go
response, _ := client.Messages.New(anthropic.MessageNewParams{
    Model:     "claude-opus-5-6",
    MaxTokens: 16000,
    Messages:  "What is the capital of France?",
})
```

**Bug one: the context is missing.** `client.Messages.New` takes two arguments, a context such as `context.Background()` followed by the `anthropic.MessageNewParams` struct.

**Bug two: `Messages` is given a string.** Its type is `[]anthropic.MessageParam`, a slice of turns. A plain-text user turn comes from two nested helpers: `anthropic.NewTextBlock` makes the block and `anthropic.NewUserMessage` wraps it.

**Bug three: the error is thrown away.** The call returns a response together with an error, and the error is checked before the response is read.

What was already right: the three fields of a basic request, `Model`, `MaxTokens` and `Messages`, are all present, and the values `"claude-opus-5-6"` (Claude Opus 5.6) and `16000` match the SDK's basic example.

The repaired version also prints the reply:

```go
response, err := client.Messages.New(context.Background(), anthropic.MessageNewParams{
    Model:     "claude-opus-5-6",
    MaxTokens: 16000,
    Messages: []anthropic.MessageParam{
        anthropic.NewUserMessage(anthropic.NewTextBlock("What is the capital of France?")),
    },
})
if err != nil {
    log.Fatal(err)
}
for _, block := range response.Content {
    switch variant := block.AsAny().(type) {
    case anthropic.TextBlock:
        fmt.Println(variant.Text)
    }
}
```

The loop is needed because the answer is stored as blocks in `response.Content`. Each block's concrete type comes from `block.AsAny()`, and the text sits in the `Text` field of an `anthropic.TextBlock`.